# Handover memo: the Anthropic credentials in our team vault

You are taking over the scripts that run our Anthropic organization, so here is what each stored secret is good for.

Most of those scripts call the Admin API, which manages the organization itself: members and roles, invites, workspaces and workspace members, API keys, rate limit reports, usage and cost reports, service accounts, workload identity federation (WIF) and customer-managed encryption keys (CMEK). It sends no messages to Claude. User profiles for end customers are handled by a separate API, User Profiles.

**The secret that begins with `sk-ant-admin`.** That prefix marks an Admin API key, which an organization admin creates in the Claude Console. It covers most Admin API endpoints, and so would an organization-scoped API key linked to a user or service account. Do not hand it to the product team, because it does not work on the Messages API.

**The product team's workspace-scoped key.** It is no use for administration. The `/v1/organizations/*` endpoints refuse it, apart from `GET /v1/organizations/me`.

**An `org:admin` OAuth token, when a job needs one.** Service accounts, federation issuers and federation rules reject API keys and take only this token. Requests that create, change or delete a telemetry destination need it too. A token whose only scope is `org:admin` fails on the Messages API, just as the admin key does.

**The scoped key for our Claude Enterprise organization.** Current SDK releases include Claude Enterprise endpoints under `client.beta.organization`: the Claude Enterprise Analytics API (`.analytics`), RBAC groups and roles (`.rbac_groups`, `.rbac_roles`) and spend limits (`.spend_limits`). A Claude Enterprise organization calls them with a key that its primary owner creates in claude.ai with the matching scopes, and an `sk-ant-admin` key is no substitute. If you need to read custom roles, the scope to ask for is `read:members`.